**Q: Honestly, if the AI's final answer looks fine, why would I care how it got there? Is there even a name for checking that?**

The name is Process Discernment. In the AI Fluency framework from Claude Academy's AI Fluency Framework Foundations course, Process Discernment means assessing how the AI arrived at its output. It has you look for three kinds of problem: logical errors, attention gaps and inappropriate reasoning. The framework keeps this separate from Product Discernment, which evaluates the quality of the output itself. Deciding that a final answer looks fine is a Product judgment, while examining the route to that answer for faulty logic, lapses in attention or reasoning that doesn't fit the task is a Process judgment.